Lena wrote a Claude Code mod, an add-on built from hooks, that shortens bulky log files before they are attached to a prompt. She improves the shortening logic, resumes yesterday's session, and finds that the old shortened versions are still in use and her hook was never consulted.

This follows from a change to `prompt.attachment` hooks in Claude Code 2.1.333. When such a hook rewrites an attachment or leaves it out, a resume reuses that result without asking the hook again. There are two exceptions: a new mod hooks it, or this call is made:

```js
$.ui.invalidate('prompt.attachment')
```

Lena's edited hook falls under the reuse rule, so she calls `$.ui.invalidate('prompt.attachment')` to have the hook asked again.